`BucketOwnerEnforced` turns ACLs off, public access is shut out, object versions are kept because versioning is on, and there is no S3 Object Lock. Together with default KMS encryption, that is the configuration of the S3 bucket that receives a Claude workspace's Sealed Safety Data. Don't also point Enterprise Frontier Safeguards on Amazon Bedrock at it. These values come from the setup file, the CloudFormation or Terraform file for customer-owned storage in the Enterprise Frontier Safeguards beta.